Being able to edit a channel is enough to change the contents of one particular Claude Tag Bundle while Claude Tag read-only mode is refusing other manual changes in claude.ai and Slack. The mode also lets people attach, detach, and delete that Bundle wherever it is attached, which can alter what Claude can use. It is the channel's own Bundle. This matters to teams using the Claude Tag API, a beta that only Claude Enterprise organizations can access.